**Q: I've got a coordinator delegating to subagents in Claude Managed Agents. Which events tell me when it spawns one, hands off work, or gets results back?**

Three coordination events cover that, and all three appear only on the primary thread, which is the coordinator's thread. You read them from the session-level stream, not from a child's stream.

- `session.thread_created` fires when a child spawns. It carries `session_thread_id` and `agent_name`.
- `agent.thread_message_sent` fires when the coordinator hands off a task. It carries `to_agent_name`.
- `agent.thread_message_received` fires when a child reports back. It carries `from_agent_name`.

Managed Agents is in beta, so send the `managed-agents-2026-04-01` header. In Python, inside the loop over the session stream:

```python
if ev.type == "session.thread_created":
    print(f"spawned {ev.agent_name}")
elif ev.type == "agent.thread_message_sent":
    print(f"task sent to {ev.to_agent_name}")
elif ev.type == "agent.thread_message_received":
    print(f"{ev.from_agent_name} reported back")
```